The citations feature of the Claude API cannot cite images. That limit has a consequence for the PDF document type: a PDF that is a scan of a document and has no extractable text can't be cited. PDF citations depend on text that the API extracts from the file and chunks into sentences, and such a scan offers none.